The Roam Research connector lets Claude change a user's graphs in Roam Research, the networked note-taking tool, as well as read them. Claude can create new pages, blocks and daily-note entries and edit existing ones. It can also add comments and reorganize blocks. For a user's encrypted graphs, the connector's listing says that Claude can append or capture information to them.